Why would a type test that passed on 0.x give `False` after an upgrade to the `anthropic` Python SDK 1.x? If it compares a `client.messages.stream()` object with `anthropic.Stream` or `AsyncStream`, it relied on a compatibility shim. Version 1.x removed the shim and its `DeprecationWarning`, so no warning accompanies the changed result. The helper's own class, `MessageStream` (`AsyncMessageStream` for async), restores the match.

```python
# 0.x, matched through the shim
isinstance(x, anthropic.Stream)

# 1.x
isinstance(x, anthropic.lib.streaming.MessageStream)
```